SuiteQL safety guardrails, multi-subsidiary and currency handling, NetSuite domain knowledge, output formatting and the correct tool-selection order are five subjects on which an AI assistant using NetSuite AI Connector can receive guidance. One listing in the Claude plugin marketplace claims all five for a single plug-in compatible with Claude. That plug-in is called NetSuite AI Companion.